**Q: Can the text of my MCP prompt include the user's input and also tell Claude which tool to call?**

Yes to both. The `format` prompt in the Claude Academy course Introduction to Model Context Protocol (MCP) does exactly this in Python. Its f-string places the `doc_id` argument between XML-style tags and then names a tool:

```python
prompt = f"""
Your goal is to reformat a document to be written with markdown syntax.

The id of the document you need to reformat is:
<document_id>
{doc_id}
</document_id>

Use the 'edit_document' tool to edit the document.
"""
```

That excerpt shows both pieces. `{doc_id}` is replaced by the ID that the user supplied, wrapped in `<document_id>` tags, and the final sentence directs Claude to make its changes through `edit_document`.